**Blocks with nothing nested inside them**

Some blocks in the Anthropic Terraform provider's `anthropic_beta_claude_tag_slack_channels` data source are typed as Attributes yet have no nested attributes listed in the schema. Four of them are the options for how Claude takes part in a channel, found under `items.settings.reply_mode`: `always_awake`, `automatic`, `mention_only` and `thread`. Two settings levels share the trait wherever they appear under `items.sources.enabled` or `items.sources.environment_id`, namely `default` and `slack_default`.

```text
items.settings.reply_mode.always_awake
items.settings.reply_mode.automatic
items.settings.reply_mode.mention_only
items.settings.reply_mode.thread
```